An operations engineer at a nonprofit receives the board's quarterly slide presentation and wants Claude to answer questions about it from a script. He has started retyping each slide into a text file and describing the graphs in his own words.

According to the Claude Cookbook recipe published March 3, 2024, the best way to get a typical slide deck into Claude is to download it as a PDF and provide that PDF directly. The Claude API's PDF support then handles both the text and the visual elements. With the Python SDK:

```python
import base64
from anthropic import Anthropic

client = Anthropic()
with open("board_deck.pdf", "rb") as pdf_file:
    base64_string = base64.b64encode(pdf_file.read()).decode("utf-8")

response = client.messages.create(
    model="claude-sonnet-5-5",
    max_tokens=8192,
    messages=[{"role": "user", "content": [
        {"type": "document",
         "source": {"type": "base64", "media_type": "application/pdf", "data": base64_string}},
        {"type": "text", "text": "How did donations change this quarter?"},
    ]}],
)
```

The same recipe listed a limit of 100 pages in total across all documents in a request.